The Contentful Remote MCP App has one requirement stated on the Claude marketplace listing for the Contentful MCP plugin. It must be installed in a Contentful environment before the Remote MCP server can be used within that environment. The condition is tied to the environment itself, so the server is usable only in environments where the app has been installed.